**Deploying a Voyage model through AWS Marketplace**

AWS Marketplace offered a way to deploy a model from Voyage AI, the embeddings provider used in the Claude Cookbook guide "Retrieval augmented generation" (July 2, 2024). The Claude documentation behind that guide listed these steps:

1. Subscribe to the model on AWS Marketplace.
2. Select the model and agree to the terms.
3. Obtain the Product ARN for the region.
4. Create a JupyterLab space in SageMaker Studio.
5. Use Voyage's notebook to deploy the model with that ARN.